Before a Windows app on the Zoom Video SDK can start, stop, pause or resume a cloud recording, it needs a pointer to the object that carries those calls. The partner-built Zoom plugin in Anthropic's `knowledge-work-plugins` repository gets one from its `IZoomVideoSDK` instance, held in `m_sdk`, and returns false if the result is null:

```cpp
if (!m_recordingHelper) {
    m_recordingHelper = m_sdk->getRecordingHelper();
}

if (!m_recordingHelper) {
    return false;
}
```

The pointer that `getRecordingHelper()` hands back is an `IZoomVideoSDKRecordingHelper*`.